How much of a fetched page reaches the context of a Claude Managed Agents agent can be bounded with one positive integer, such as `50000`. The bound covers text only, so a PDF or other binary content enters uncapped. It applies to page fetching and not to web search. In the Claude Console the value is entered in the agent's Raw view. The setting is `max_content_tokens`, written on the `web_fetch` entry of the toolset's `configs`:

```json
{ "type": "web_fetch", "name": "web_fetch", "enabled": true, "blocked_domains": ["ads.example.com"], "max_content_tokens": 50000 }
```